When an MCP server needs to show a form, a picker or a confirm dialog directly inside the chat, it needs interactive UI widgets rendered inline. Anthropic's `mcp-server-dev` plugin has a skill for adding them, usable whether the server is remote or is an MCPB bundle (a packaged local stdio server). That skill is `build-mcp-app`.